**`Couldn't send feedback (server returned <status>)` in Claude Code**

When `(server returned <status>)` directly follows `Couldn't send feedback`, the status is the response code that the feedback service returned for a report from the `/feedback`, `/bug`, or `/share` dialog. If the service also sent its own message, that text comes after the code, as in `(server returned 403: Access Forbidden)`. Treat the report as not received.